**`reach` on a Plugins API plugin object**

`reach` is a classification field on a plugin in the Claude Enterprise Plugins API. Its value is `contained`, `privileged`, `remote`, or `null`. A plugin that declares an MCP server or a CLI is an example of `remote`, and `null` means unclassified. The field describes the served version, which is the version members receive, so it says nothing about a newer version that is stored but not served.